Three short questions come first when a user configures Anthropic's employment-legal plugin, before the interview turns to employment matters. According to the setup skill, the answers adjust how the plugin behaves and leave its capabilities unchanged. This opening group is labelled Part 0, "Who's using this, and what's connected", and it belongs to the cold-start-interview skill that the employment-legal plugin in the claude-for-legal GitHub repository runs on a fresh install.